**Anthropic's cost article is dated September 8, 2026, but it shows Opus 5.5 results. Opus 5.5 came out after that, right?**

Right. Opus 5.5 launched on September 22, 2026, two weeks after Anthropic first published "Reducing cost and improving performance with Claude Platform" on September 8, 2026. The original version of the article included benchmarks reflecting the cost and performance of using Opus 5 and Sonnet 5. Anthropic later re-ran several of those benchmarks to incorporate or highlight Opus 5.5 and added an update note to the article saying so. The note says several benchmarks were re-run and does not say that all of them were.